**Our team reaches Claude through Google Cloud and Microsoft Foundry rather than Anthropic directly. Do we lose the streamed thinking status lines?**

You keep them. Thinking titles, the short lines that report what Claude is working on as it thinks, are in beta through the Messages API on these platforms:

- Claude API
- Amazon Bedrock
- Claude Platform on AWS
- Claude Models on Google Cloud (Anthropic managed)
- Claude Models on Google Cloud (Google managed)
- Microsoft Foundry

On each of them, every model that supports the feature is covered. The `thinking-display-titles-2026-12-01` beta header is still required with each request. Bedrock's `bedrock-runtime` endpoint is a separate case with its own model list and a header caveat for Claude 4.6 and earlier models.